The k12-check-for-understanding skill, part of Anthropic's anthropics/k12-teacher-skills repository, gives Claude an extra verification step when a subagent is available. Claude passes the subagent the student handout alone, withholding the answer key, the teacher guide and any context. The subagent is asked to answer each item and to report every choice it can defend. The skill's stated reason is that "a fresh reader cannot rationalize toward the answer you meant."